Daniel, a librarian building a reference assistant, has copied full web addresses from his browser into the list of sites his agent may search. He also wonders how long the list can get, and whether he can leave it empty while he decides.

In the Anthropic Terraform provider's `anthropic_beta_bedrock_agent` resource, a Managed Agents agent on Amazon Bedrock, the `web_search` lists `allowed_domains` and `blocked_domains` follow the same format rules. Each entry is a plain hostname such as "docs.example.com". It carries no scheme and no port, although an optional path suffix is accepted. Daniel therefore strips the scheme and any port from each address.

```terraform
allowed_domains = ["docs.example.com"]
```

Either list holds at most 64 entries. An empty list is rejected, so while Daniel is undecided he omits the field altogether instead of writing `[]`.